Amara's design studio keeps all its working documents in one shared workspace. She wants new proposals to land there, but she worries about an existing page being replaced.

In Anthropic's Small Business plugin, the choice for her is the `notion` document preference. The plugin's `shared/document-format.md` says the document is then created as a page through the Notion connector, in a destination the owner names, and that an existing page is never overwritten. The write rules are the same ones `shared/artifact-style.md` sets for the `notion` preference.

The file also covers the day the connection is missing. If Notion is not connected for that run, it tells Claude to say so and fall back to the HTML artifact, the plugin's styled page, without blocking the deliverable. Amara would still get her proposal, along with notice that it did not go to Notion.